**Can I get Agent SDK telemetry into my own monitoring stack?**

*I'm fairly new to running agents in production. Our ops team already operates a telemetry collector for other services. Can an app built on the Claude Agent SDK report there too, or am I stuck printing messages to the console?*

It can report there. A hosted Claude Agent SDK deployment can export OTEL (OpenTelemetry) data to a collector that you operate. Three signal types are covered: traces, metrics, and logs. This capability falls under the Agent SDK's observability topic, so "Observability" is the term to search for when you set up the export.

If you also want to know what each session spends, Agent SDK cost tracking provides per-session token and cost accounting.